**My understanding is that Claude shouldn't install pptxgenjs up front when it uses Anthropic's pptx skill. Correct?**

That's right. The pptx skill in the anthropics/skills repository lists the npm package `pptxgenjs` as a dependency and describes it as preinstalled. Its instruction to Claude is to install the package only if this call fails:

```js
require('pptxgenjs')
```

When the `require` succeeds, no installation is called for. The package matters for new presentations, since the skill's approach to creating a deck is to write a `pptxgenjs` script. Editing an existing deck follows a different route in the skill, which is to unpack the file, edit `ppt/slides/slideN.xml` and zip it again.